A recruiter's tooling team built an agent that posts job ads across many boards. Short runs go well, but on long ones the agent seems to lose track of what it was asked and what it already attempted.

Anthropic names this as the real limitation of a rolling buffer, the technique of keeping only recent screenshots. Per "Best practices for computer and browser use with Claude" (May 13, 2026, covering the Claude 4.6 family and Claude Opus 4.7), anything outside the buffer is gone: the original instructions, what the agent already tried, and where it stands in the task disappear with the pruned screenshots. For short computer use tasks, under about 50 actions, that is fine. Anything longer should combine the rolling buffer with compaction, which summarizes the conversation before discarding it.